**Q: I ran a batch of concurrent LLM analyses and my terminal is one giant wall of text. How does the Claude Cookbook example keep its results readable?**

It loops over the returned list and prints a divider after each item. The Python notebook "Basic workflows" (December 19, 2024) uses its `parallel()` helper, which runs one prompt over several inputs concurrently and returns a list of strings. Here `stakeholders` is a list of four group descriptions:

```python
impact_results = parallel(
    """Analyze how market changes will impact this stakeholder group.
    Provide specific impacts and recommended actions.
    Format with clear sections and priorities.""",
    stakeholders,
)

for result in impact_results:
    print(result)
    print("+" * 80)
```

The expression `"+" * 80` produces a line of 80 plus signs, which marks where each analysis ends. The notebook presents this as sample code rather than production code.